A paralegal at a small firm has been told that the contracts plugin can track which client he is working for, but he does not know what to type. In the commercial-legal plugin from Anthropic's claude-for-legal repository, the command is `/commercial-legal:matter-workspace`, which manages matter workspaces, the separate context kept for each client or engagement. Its argument hint reads:

```
<new | list | switch | close | none> [slug]
```

The first word picks the action, because the `matter-workspace` skill tells Claude to dispatch on the first token of `$ARGUMENTS`. The slug, shown in brackets as optional, is the short name of a matter. To make an existing matter active, the paralegal would type `/commercial-legal:matter-workspace switch zenith-renewal`, while `/commercial-legal:matter-workspace list` needs no slug at all.